**Setting up mobile push notifications for Remote Control**

Mobile push notifications for Claude Code Remote Control require feature-flag fetching to stay on. With that in place, setup has four steps:

1. Download the Claude app for iOS or Android.
2. Sign in with the same account and organization you use for Claude Code in the terminal.
3. Accept the notification permission prompt from the operating system.
4. In your terminal, run `/config` and enable **Push when Claude decides**, **Push when actions required**, or both.